# A first-week conversation about Claude products sold through AWS

**New engineer:** Two things called Claude can be bought through AWS Marketplace. Can I build on either?

**Mentor:** Only one is an API platform. Claude Enterprise procured through AWS Marketplace is a claude.ai plan, which is the Claude chat product. You manage it at claude.ai, and its account and migration behavior differ from those of Claude Platform on AWS.

**New engineer:** So Claude Platform on AWS is the one for code.

**Mentor:** Yes. It offers the full Anthropic platform through an AWS account: the Messages API, Agent Skills, code execution and beta features. Anthropic runs it on infrastructure that Anthropic manages.

**New engineer:** I assumed that Claude on AWS meant Bedrock.

**Mentor:** Claude in Amazon Bedrock is a third product, where AWS operates the inference stack. It is billed as a native AWS service, you work in the Bedrock Console, AWS manages rate limits and quotas, and AWS is the inference data processor. For Claude Platform on AWS, billing runs through AWS Marketplace, Anthropic manages the limits and quotas, and you open the Claude Console (`platform.claude.com`) through the AWS Console.

**New engineer:** When is Bedrock the right pick?

**Mentor:** When an organization requires FedRAMP High, needs AWS as its sole data processor, or needs AWS-operated Claude. Bedrock runs entirely on AWS-controlled infrastructure, with AWS as the operating party.

**New engineer:** And with no AWS involved?

**Mentor:** That is a direct Anthropic account. It covers the first-party Claude API and claude.ai plans billed by Anthropic, managed in the Claude Console and at claude.ai.